# `installedUpdateEnforcementEnabled` and `installedUpdateEnforcementHours` in Claude Desktop

`installedUpdateEnforcementEnabled` and `installedUpdateEnforcementHours` are managed configuration keys that shipped in Claude Desktop v3.6556.1 (2026-10-22). The first is a boolean described as "Restart to apply installed updates", and the second is an integer, the "Installed-update enforcement window". Those names are for MDM deployment through a plist or the registry. Local-file and bootstrap configuration use this JSON:

```json
{
  "autoUpdate": {
    "installedUpdateEnforcement": {
      "enabled": "<boolean>",
      "enforcementHours": "<integer>"
    }
  }
}
```